mcp-atlassian is an existing MCP (Model Context Protocol) server that allows Claude to access two services, Confluence and Jira. Connected to Claude Code, it brings both within Claude's reach during development work. The connection goes through the MCP client that is built into Claude Code, and MCP servers are added using the `claude mcp add` command.